Running `ant beta:sessions connect <session-id>` from Anthropic's `ant` CLI first loads the transcript of a Claude Managed Agents session, then keeps following it live. While attached, the user has three ways to step in: send the agent a message, interrupt it, or allow or deny a tool call that is waiting for approval. None of these is available when the session is archived or its status is `terminated`, because the view is then read-only.